**When several Claude Enterprise spend limits could apply to the same person, which one wins? And what about someone I never assigned any limit to?**

The member's individual spend limit, a monthly limit set for that one person, applies first. Next in order is their group spend limit, the monthly amount given to each member of a group.

A member who has neither of these, and who also has no seat-type default, has no spend limit of their own. That person still isn't uncapped. The organization spend limit, which caps spending for the entire organization, continues to apply. So does any pooled group budget, which is a shared monthly amount that a group draws from. If you want such a member to have a personal ceiling, set an individual limit or put them in a group that has a group spend limit.